**Playing a macOS system sound when Claude Code needs you**

To hear a sound on a Mac whenever Claude wants your attention, whichever terminal hosts Claude Code, have it run the command `afplay /System/Library/Sounds/Glass.aiff`. The mechanism that triggers the command is a Notification hook, declared in `~/.claude/settings.json`. This particular example is for macOS, and Claude Code's built-in notification still fires next to it.

```json
{
  "hooks": {
    "Notification": [
      {
        "hooks": [{ "type": "command", "command": "afplay /System/Library/Sounds/Glass.aiff" }]
      }
    ]
  }
}
```